An **Actual titling / beneficiary** cell, in the comparison table of the estate-and-tax-brief skill from Anthropic's Claude for Financial Advisors plugin, carries the value that a system returned and names that system. Where the system reports owners and their roles, as a custodian does, the cell lists each owner with the role given (owner, joint tenant, trustee) beside the registration. A cell that one system filled never also marks another system as pending, because "— pending [system]" is only for a cell that no system returned.